**Worked example: three teammates install one bundle**

Priya has written a local MCP server that works with the Git repositories on a developer's laptop. She packaged it as an MCP Bundle, the `.mcpb` zip archive that Claude Desktop installs as a desktop extension. The server needs to know which folder holds the repositories, so she declared that setting in the `user_config` section of `manifest.json`. Claude Desktop generates a settings UI from that section automatically. She packs the bundle:

```bash
mcpb pack
```

She then sends the resulting `.mcpb` file to three teammates. Each one happens to pick a different install method, and all three are supported.

- Tomás double-clicks the `.mcpb` file.
- Mei drags the file and drops it into the Claude Desktop window.
- Jon opens Claude Desktop, goes to **Settings > Extensions > Advanced settings > Install Extension…** and selects the file.

The methods lead to the same place. An installation UI opens, where each teammate reviews the extension's details and permissions, configures the required settings, grants permissions and completes the installation. Priya's instructions for that screen can therefore be identical for everyone.

A fourth teammate, Ada, joins a week later and finds that the extension isn't in her Claude Desktop. That is expected, because MCPB installation is per-user: the earlier installs apply only to those three people. Ada needs the `.mcpb` file and must install it separately on her own system, using any of the three methods.